**Q: Some of my Claude Fable 5 calls come back fast and others take ages. What kind of task makes them long?**

The long ones tend to combine a hard task with a higher effort setting. Effort is the primary control over the balance of intelligence, latency and cost, and at the higher levels a single Claude Fable 5 request on a difficult job can last many minutes. It happens especially when the job has the model gather context, build something, and then verify its own work. A request to study a code base, implement a feature and check the result involves all three. Longer turns are the default on Claude Fable 5, and they rank among the largest shifts that teams run into when adjusting to the model.